**Writing one Claude Code path rule that applies inside every project**

To make a rule in `~/.claude/settings.json` apply inside every project, give it a path that doesn't depend on the settings file's anchor. Two prefixes do that: `//`, which starts at the filesystem root, and `~/`, which starts at the home directory. A one-slash pattern doesn't work for this purpose, since Claude Code resolves it under `~/.claude` in user settings. The deny rule `Read(/secrets/**)` shows the mistake: what it blocks is `~/.claude/secrets/**`, and the project's own `secrets` directory isn't covered.